**Following one thread's events in a Managed Agents session**

Streaming the events of a single Managed Agents session thread uses GET `/v1/sessions/{session_id}/threads/{thread_id}/stream`; the route ends in `/stream` directly after the thread ID and is not `.../events/stream`. The Anthropic Python SDK types the result as `BetaManagedAgentsStreamSessionThreadEvents` and exposes it as the beta method `client.beta.sessions.threads.events.stream`. Listing those events goes to `/v1/sessions/{session_id}/threads/{thread_id}/events` through `client.beta.sessions.threads.events.list`. Thread events have no `send`; that method belongs to `client.beta.sessions.events`.

```python
# client: Anthropic Python SDK client; *_params: request parameters
client.beta.sessions.threads.events.stream(thread_id, session_id=session_id, **stream_params)
client.beta.sessions.events.send(session_id, **send_params)  # session level only
```